**Testing an app tool in Claude**

An app tool is a tool that an MCP App registers in its view (one rendered instance of the app's UI) so that Claude can change what is on screen. Test it in Claude on the web:

1. Add the server as a custom connector.
2. Start a new conversation with the unified Claude experience, which combines chat and Cowork.
3. Set the message box's permission setting to **Manual**.
4. Ask Claude to open the app, naming the connector.
5. Request a change in a second message.

With a shopping list app's `add_item` tool, Claude asks you to approve **Add item**. Some organizations and conversations lack app tools.